**If I filter out the known bad project types, can I drop my `404` handling?**

*Before calling the Admin API project tag endpoints, my job removes four kinds of claude.ai project: ones protected with trusted devices, deleted ones, other organizations' ones, and ones claude.ai creates for its own features. Everything left should succeed, I think.*

Keep the handling. Those four kinds do return a `404` error, but they're named as examples "among others", so the list isn't complete. A request for a project that passes your filter can still come back as `404`. Have the job record the failing project ID and continue with the rest, then match the error to its fix on the "Project tags troubleshooting" page. The project tag endpoints, which read and set labels such as `cost_code`, are in beta for eligible Claude Enterprise organizations.